Anthropic's Python and TypeScript SDKs include a computer toolset class, currently in beta, for computer use (desktop control) on the Claude API. The class parses each action that Claude requests and builds the result for it. Developers in those two languages should start there. The class is beta even though the underlying computer toolset, `computer_toolset_20260801`, is generally available, and the application still supplies the sandboxed desktop.